**Five mistaken beliefs about Message Batches in the Anthropic Python SDK**

A Message Batch is a set of Claude Messages API requests that are processed asynchronously. Each belief below leads to faulty Python code.

*"The `.data` attribute of a listing has everything."* On the object returned by any `list()` call, `.data` holds one page of items and no more. Looping over the returned object itself fetches the following pages automatically and yields the complete set.

*"A one-word answer needs only a few tokens."* That reasoning fails for Claude Haiku 5.5 (`claude-haiku-5-5`), which thinks by default and counts the thinking toward `max_tokens`. Anthropic's batch example for single-word classification sets `max_tokens=1024`.

*"The first content block is the reply."* Select blocks by their type instead of their position:

```python
text = next((b.text for b in msg.content if b.type == "text"), "")
```

Here `msg` is the message of a succeeded result. When it contains no text block, `text` becomes an empty string.

*"A cancel call returns the status `ended`."* The object that comes back reports `"canceling"`:

```python
cancelled = client.messages.batches.cancel(message_batch.id)
print(f"Status: {cancelled.processing_status}")  # "canceling"
```

*"Every request in a cached batch needs its own system prompt."* In Anthropic's example of a batch with prompt caching, the `system` blocks are the same in all requests, including the large document marked with `cache_control`. So are the model, `claude-opus-5-6`, and `max_tokens=16000`. Two values differ per request: the `custom_id`, built as `f"analysis-{i}"`, and the user's question in `messages`.